Old maintenance-report sessions at a car wash franchise reappeared after a database restore, and one of them won't go away when the admin tries to file it.

A restore of a self-hosted Claude Managed Agents server undoes later cleanup, so the administrator repeats each forced stop, archives each session that ended after the backup, and deletes again each one that was deleted. Some sessions resist: a `running` session refuses both archive and delete, and an `idle` one with a queued message can refuse the archive.

Pause the session's agent and retry once the agent is `paused`. Interrupting the session is the worse choice, because the agent can then answer a queued message again. If you read the agent list before the restore and neither noted that agent as paused nor archived it, unpause it after the last archive and delete.